**Q: I jump between five or six repos, and I have my own habits that I'd like Claude Code to respect in all of them. Do I have to paste them into every project's CLAUDE.md? My teammates wouldn't love that.**

There's no need to. Besides the project-level CLAUDE.md in each repo's root, Claude Code supports a user-level CLAUDE.md, a Markdown memory file that lives in your configuration folder. It is just for you, and it applies across all of your projects, which makes it the right place for personal preferences. Write them there once and they follow you from repo to repo. The project-level files, which are shared with the team, can then stay about the project itself.